**Filter first, decode second**

A language-school scheduling tool loads signing keys in a loop that decodes every entry, then discards the types it cannot use. It has run cleanly so far, and the developer asks whether the order matters.

It does, with a deadline. For the beta Access Transparency transparency log, `GET /v1/compliance/transparency_log/keys` returns a `log_keys` array. The ML-DSA-65 key starts signing on February 5, 2027, and the array lists it once it does. Its `verifier_key` string is encoded differently: the type identifier is the byte `0xff` followed by the text `axt.anthropic.com/ml-dsa-65`, where an ECDSA key uses the byte `0x02`.

A self-maintained verifier must read each entry's `algorithm` (such as `ecdsa_p256_sha256` or `ml_dsa_65`) and skip any it does not support before parsing `verifier_key`. Reverse the loop's two steps before February 5, 2027.